**The Zoom plugin's caching sample keeps a response for one minute by default, right?**

That's right. The rate-limiting guide in the partner-built Zoom plugin (Anthropic's knowledge-work-plugins repository) recommends caching Zoom API GET responses, and its `cachedGet` helper defaults `ttlMs`, the time to live, to 60000 milliseconds:

```javascript
const cache = new Map();

async function cachedGet(path, ttlMs = 60000) {
  const cached = cache.get(path);
  if (cached && Date.now() - cached.time < ttlMs) {
    return cached.data;
  }
  const data = await zoom.request('GET', path);
  cache.set(path, { data, time: Date.now() });
  return data;
}
```

Entries live in a `Map` keyed by request path, each with a timestamp. Data younger than the TTL comes straight from the cache, and anything older triggers a fresh request that replaces the entry.